The brief-section-drafter skill in Anthropic's claude-for-legal repository (litigation-legal plugin) has Claude tag each citation by origin, and it says those tags must never be stripped or collapsed. According to the skill, citations tagged `verify`, namely `[web search — verify]` and `[model knowledge — verify]`, carry higher fabrication risk than citations retrieved through a research tool, so they should be checked first. It describes the tags as the reviewing attorney's fastest signal about which citations to Shepardize (confirm are still good law) first before the brief is filed.